Odd outputs from a fitness app's workout planner get filed as bug tickets, and each ticket has a field for the identifier of the API call. A developer testing `claude-sonnet-4-6` through the OpenAI Python SDK read that field from a header named `request-id`, got nothing, and started generating random identifiers locally.

Locally made values are not the Claude API's own request ID, and the real one is present in the response. With Anthropic's OpenAI SDK compatibility layer, which lets the OpenAI SDK call the Claude API, the `x-request-id` header is fully supported. It carries the Claude API request ID in place of the `request-id` header. Given the response headers as a dictionary, the ticket code becomes:

```python
def ticket_request_id(headers):
    return headers.get("x-request-id")
```

Code that already reads OpenAI's `x-request-id` header needs no change when it is pointed at `https://api.anthropic.com/v1/`.